**Running all subagents on one model**

To put subagents, teammates, and workflow agents on a single model in Claude Code v2.1.257 or later, two environment variables are needed. One names the model (`CLAUDE_CODE_SUBAGENT_MODEL`) and the other enforces it (`CLAUDE_CODE_SUBAGENT_MODEL_FORCE` with the value `1`). For Haiku, add both under `env` in a settings file:

```json
{"env": {"CLAUDE_CODE_SUBAGENT_MODEL": "haiku", "CLAUDE_CODE_SUBAGENT_MODEL_FORCE": "1"}}
```

Verify the change with `/tasks` during a subagent's run. The exceptions are a fork and a skill running in a subagent with `model: inherit`, which both follow the parent conversation.